**Revising part of a process diagram without starting over**

When a procedure changes, rebuilding its whole flowchart is unnecessary if Claude has context on the existing diagrams and the conventions they follow. With that context, Claude changes the specific sections and keeps them consistent with the rest. It gets this context inside a Project dedicated to process mapping, where Project Knowledge holds the process documents and flowchart standards. To make a revision, open a new conversation in that Project and describe what changed.